The hook-development skill, part of Anthropic's plugin-dev toolkit in the claude-plugins-official GitHub repository, keeps three working example hook scripts in its `examples/` directory. Hooks are event-driven automation scripts that run in response to Claude Code events. `validate-write.sh` is an example of file write validation, `validate-bash.sh` is an example of Bash command validation, and `load-context.sh` is an example of loading context on the SessionStart event, which fires when a session begins.